**Q: Can a user just turn off the label blocking on their own machine?**

On a device without a device-management profile, yes. Label blocking for Claude Desktop's local Microsoft 365 connector comes from the `sensitivityLabels` list in the connector's `managedMcpServers` entry, which names the Microsoft Purview labels to block. If the device has no device-management profile, the user can edit the configuration and remove that list. Unmanaged devices are therefore one of the cases that label blocking doesn't cover, and you shouldn't count on the list to protect content there. This gap is one reason the setting should not replace your organization's own access controls.